Each time a cook using a menu-costing app goes to check the walk-in fridge, the next reply from Claude Fable 5.2 is billed for storing the supplier price list afresh. The developer wants to know how much a different setup could save.

The price list sits in the prompt cache, which holds a prompt's repeated opening for 5 minutes or 1 hour. A third option keeps the 5-minute cache warm with keep-alive requests, `max_tokens: 0` calls on the unchanged prefix. Anthropic compared them on a 20-issue triage job with Claude Fable 5.2 at `high` effort. Per-session USD costs, ordered 5-minute, 1-hour, keep-alive, were:

- No pauses: $2.18, $2.66, $2.23
- 10% of turns paused: $4.16, $2.82, $2.29
- Every turn paused 6 minutes: $20.36, $2.61, $2.50

The plain 5-minute cache won only without pauses. For short fridge trips keep-alive fits, though the 1-hour cache was cheaper with 45-minute pauses.